**Q: need exact wording: Claude Fable 5 agent, long unattended refactor, reports must cover failed tests and skipped steps**

Use a progress-audit prompt, which ties every claim to evidence from the current session:

```text
Before reporting progress, audit each claim against a tool result from this session. Only report work you can point to evidence for; if something is not yet verified, say so explicitly. Report outcomes faithfully: if tests fail, say so with the output; if a step was skipped, say that; when something is done and verified, state it plainly without hedging.
```

It gives Claude Fable 5 a rule for four situations. Unverified work gets flagged as unverified. Failing tests are reported along with their output. Skipped steps are admitted. Work that is finished and verified is stated plainly, with no hedging.